Some administrators want Claude Desktop users to be able to move a device to an Enterprise Admin Console organization, provided it is the administrator's own. Restricting the device with a `deploymentMode` of `3p` or `1p` (Claude Desktop 4.16336.0 or later) doesn't fit that goal, because both values block the move and also remove the Claude API account sign-in, which the app then won't show or accept. The key that permits the move to one's own organization only is `forceLoginOrgUUID`.